To trigger a specific action from a Claude plugin by name, what you do depends on where you're working. In chat on claude.ai or the desktop app, type `/` in the message box and look among the skills, because the action is loaded as a skill there. Cowork and Claude Code take the typed form `/plugin-name:command` instead. These named actions are the plugin's commands.